Before her veterinary clinic's appointment assistant ships, a lead engineer wants a review checklist. A teammate wired Claude to the scheduling functions, and she needs to know which parts of the exchange to inspect.

Tool use on the Claude API has five pieces, so her checklist has five lines:

1. **`tool_use` blocks.** Claude's request to run a tool, holding the tool name, a unique `id` and the structured `input`.
2. **`tool_result` blocks.** What the clinic's code returns after running the tool.
3. **`tool_use_id` matching.** Each result carries the `id` of the call that it answers.
4. **`stop_reason` checking.** The value `"tool_use"` tells the code that a tool call is waiting.
5. **`is_error` signaling.** A failed tool returns its error message with `is_error: true` instead of crashing the program.

All five appear in a hand-written loop, so she can trace each one through the teammate's code.